Returning to a client's project after two months, a freelance web developer opens Claude Code to pick up an old conversation about the checkout flow and finds that it is gone.

Claude Code saves each session as a local transcript file, and those files don't stay forever. Retention is 30 days by default, and transcripts age out under Claude Code's retention sweep rules, which govern when old session data is deleted. Archiving a session in the session picker only hides it; the sweep still deletes an archived session's transcript.

Because she often leaves projects idle for longer than a month, she should change the retention period. The setting is `cleanupPeriodDays`, and it belongs in `settings.json`. Someone who wants old transcripts cleared on a shorter schedule changes the same setting in the other direction.